A freelance programmer has inherited a client's document database with no handover notes. In her first week she has to find out what is stored there, tidy up how records are grouped, speed up a sluggish lookup, and write new application code that will not break. She asks which Claude add-on is meant for that spread of work.

According to its Claude marketplace listing, the MongoDB (Self-Managed MCP) plugin is used for four things: to explore data, manage collections, optimize queries, and generate reliable code with MongoDB best practices. Those four purposes line up with her list: exploration for the unknown contents, collection management for the tidying, query optimization for the slow lookup, and code generation for the new features. The plugin connects to her client's MongoDB deployment through a self-managed MongoDB MCP Server using the connection string.